**Looking at one slice of a huge log**

Support engineer Kofi knows the error he cares about sits near line 48,000 of a very large server log. Before asking his Python agent about it, he cuts those lines into a temporary file by hand.

The cutting is unnecessary, because the `Read` tool in the Claude Agent SDK for Python can open part of a file. Its input has one required key and two optional ones. `file_path` is the absolute path of the file to read. `offset` is the line number where reading begins, and `limit` is how many lines to read.

A call covering 200 lines from line 47,900 looks like this:

```python
{
    "file_path": "/var/log/app/server.log",
    "offset": 47900,
    "limit": 200,
}
```

Both `offset` and `limit` are typed `int | None` and are measured in lines. Kofi can simply tell the agent the full path and the line range.